**Looking at Claude Code's `stream-json` output, my MCP tool's result is now raw JSON. It used to be my nicely formatted sentence. What changed?**

Your tool most likely started returning `structuredContent`, the JSON object an MCP App's UI draws from. Once an MCP tool returns it, the `tool_result` Claude receives in Claude Code is that object as a string rather than the tool's `content` text.

For the quickstart's `roll_dice` tool, the `tool_result` looks like this:

```text
{"sides":20,"count":3,"rolls":[7,11,12],"total":30}
```

The server still sends both parts: a direct `tools/call` request with `curl` shows the `content` text block next to `structuredContent`. Claude Code also continues to call the tool and report the rolls; the difference shows up in the `stream-json` output.